Sensor readings sit at the very top of the prompt in a greenhouse-monitoring service, followed by pages of growing guidelines that never change. Hoping for faster advice, the developer considers sprinkling cache markers across the Claude API request wherever they seem to fit.

Prompt caching is placed with `cache_control` markers, and their positions should come from a deliberate design, checked against current durations, limits and prices, not from improvisation. The governing rule is order: static content first, then whatever varies. Caching works on a prefix, so the guidelines have to come ahead of the temperature and humidity figures that differ on every call.

Reordering carries a risk of its own. It changes the prompt that Claude reads, so the new layout must pass an eval, a fixed set of test cases, to confirm the advice is still good. Usage data then shows whether cache reads actually occur.